Three parcels, three lookups: a courier company's agent uses the same tracking tool once per parcel. The developer has been labeling each answer with the tool's name, which cannot say which parcel an answer belongs to.

Managed Agents pairs a custom tool result with its call by event ID. Each time the agent requests a tool that the application runs, the session produces an `agent.custom_tool_use` event, and that event's own ID goes into `CustomToolUseID` in the Go SDK's beta result type. An example value is `"sevt_abc123"`.

```go
result := &anthropic.BetaManagedAgentsUserCustomToolResultEventParams{
    CustomToolUseID: "sevt_abc123", // ID of the agent.custom_tool_use event
    Content: []anthropic.BetaManagedAgentsUserCustomToolResultEventParamsContentUnion{{
        OfText: &anthropic.BetaManagedAgentsTextBlockParam{Text: "Parcel 2 is out for delivery."},
    }},
}
```

The courier service keeps each event's ID next to its lookup and sends `result` as `OfUserCustomToolResult` through `client.Beta.Sessions.Events.Send`. It reads `evaluated_permission` beforehand, confirming an `ask` before running the lookup and leaving a `deny` unrun and unanswered.